**Comparison: What GLBA, HIPAA, FERPA and COPPA Add to a DPA**

The dpa-review skill in the privacy-legal plugin of Anthropic's claude-for-legal repository lists what a Data Processing Agreement (DPA) needs when the processing touches one of four federally regulated data categories. The requirements below are the skill's.

| Regime | Trigger | What the DPA needs |
|---|---|---|
| GLBA / Reg P | Financial account data or "nonpublic personal information" (NPI) about consumers | An NPI-sharing restriction consistent with 15 U.S.C. § 6802(a)-(c) and Reg P (no sharing for marketing to non-affiliated third parties without opt-out / opt-in); safeguards language aligned with the Safeguards Rule (16 C.F.R. Part 314); incident notification that reaches FTC/OCC timing where applicable; a clean carve-out so a CCPA § 1798.145(e) exemption doesn't accidentally waive GLBA-level obligations |
| HIPAA | Protected health information (PHI) held by a covered entity or business associate | A Business Associate Agreement (BAA) layered with or integrated into the DPA per 45 C.F.R. § 164.504(e); HITECH-aligned breach timing (60 days to the covered entity; covered entity 60 days to HHS; 500+ threshold for media); a permitted-uses clause; subcontractor BAA flow-down |
| FERPA | Education records held by a school or a service provider acting for a school | A "school official" / directory-information framing consistent with 34 C.F.R. § 99.31; parental-consent flow-through; handling of state analogs (NY Ed Law 2-d, CA SOPIPA, IL SOPPA) |
| COPPA | Data from children under 13, collected by an operator of an online service directed to children or with actual knowledge | Verifiable-parental-consent flow-through; retention limits; deletion-on-request machinery; a prohibition on behavioral advertising absent verifiable parental consent |

Parental consent appears in both the FERPA and COPPA rows, though only the COPPA row calls for it to be verifiable. For HIPAA, the skill says that a commercial DPA without BAA flow-down for PHI is a defect.